**Q: Slack × Claude Managed Agents quickstart: which file do I edit to change the agent, and how does the change go live?**

Edit `agents/slack-assistant.md`, then run the `ant` CLI's apply command bare, with no directory names:

```bash
ant apply --yes
```

That publishes your edit as a new agent version. Changes to the session side live elsewhere, in `src/agent.ts`. An extension can touch either file or both. A `multiagent` setting, for example, goes in the agent file, while mounting a GitHub repository means adding a `resources` entry on `sessions.create`, which is the session side.